**A new tool, a careful client and an honest description**

Say you add a calendar-rescheduling tool to an agent in Claude Managed Agents. Its effects are reversible, no person has to approve it, and relayed end-user text may trigger it, so `always_ask` isn't called for. Your client also checks `evaluated_permission` on each `agent.custom_tool_use` event before running anything. Under those conditions the recommended `permission_policy` is `auto`. Write the description so that it names the effect, for example "Move an existing meeting to a new time", since `auto` depends on the tool's name and description.